**Graph permissions and model versions for the Outlook add-in**

An admin must consent to four Microsoft Graph permissions for one of Claude's Office add-ins when it runs through Amazon Bedrock, Google Cloud Vertex AI, Microsoft Foundry, or an LLM gateway: `User.Read`, `offline_access`, `Calendars.Read`, and `Mail.ReadWrite`. Consent can go through the organization's own Entra app registration or through Anthropic's app. The chosen connection path also has to offer Claude Sonnet 5 or later, or Claude Opus 4.7 or later. The add-in with these requirements is Claude for Outlook.